**Q: My stdio probe came back with `UnsupportedProtocolVersionError`. An error means an old server, so I drop down to `initialize`, right?**

That would be the wrong branch. Under MCP specification 2026-07-28, when a stdio server answers `server/discover` with a recognized modern JSON-RPC error such as `UnsupportedProtocolVersionError`, the server is modern, meaning it uses per-request metadata. It just doesn't support the version your client asked for in `_meta`. Look at the `supported` list that the server advertises and use one of those versions. Do not fall back to `initialize`. Only an error outside the recognized modern set, or silence past a reasonable timeout, marks a server as legacy.